**Reading one vertical end to end**

A solutions architect has an afternoon to explain to her team how the retail demo in Anthropic's anthropics/commerce-agents repository is put together. She asks how many servers it needs and where the sample products come from.

Every vertical in the examples has the same shape. Its `api/` folder is one FastAPI process holding the two mock backends, the two agent configs in `agent_config.py`, the vertical's own routes and presentation extensions, and the merchant router mounted under `/api/merchant`. Its `data/` folder holds the fixtures that both backends load, and the vertical's README lists them.

Two Next.js apps complete it: `storefront-web/` and `merchant-web/`. They supply the vertical's cards, views and tokens, built over the shared `web-shared` package. For retail she sketches `retail/api/`, `retail/data/`, `retail/storefront-web/` and `retail/merchant-web/`.